An eval run after a Claude API cost change may show a lower cost per task alongside a lower pass rate. That result calls for undoing the change and recording why it was undone. Money saved at the price of correct answers is not treated as an improvement, because spend is measured per completed task. In the keep-or-revert step of cost optimization, where each lever is applied and measured alone, this outcome falls on the revert side.